Terraform works with Claude Platform resources, and two points matter when adopting it. Resources that already exist can be imported, so its use is not limited to new ones. The credentials required are not uniform either: they depend on the kind of resource, and a developer should confirm what each kind needs.